`mountPath` and `MountPath` are SDK-specific spellings of `mount_path`, the Claude Managed Agents (beta) parameter that sets where a file resource is placed in the session's sandbox. Java and PHP use `mountPath`, while C# and Go use `MountPath`. The Python SDK keeps the underscore form:

```python
{"type": "file", "file_id": "file_abc123", "mount_path": "/data.csv"}
```

Under each spelling the parameter is optional, and its value is rooted under `/mnt/session/uploads/`.